To rehearse a lockout, a ferry operator's engineer has an Owner delete the test server's address from the approved list. He then asks Claude about sailing times, and the timetable tools still answer. He is about to report the test as broken.

The result is expected for an MCP tunnel in Claude Enterprise. Anthropic checks an address against the Claude IP allowlist when setup runs and when a tunnel client connects. For a tunnel client that is already connected, an allowlist change takes effect at its next connection, which happens within 24 hours.

The engineer should judge the rehearsal after that next connection instead of minutes after the edit. If the address is still missing then, the tunnel client logs `HTTP 403 Forbidden`, and an Owner or Primary Owner restores access by adding the egress address again.